**`CLAUDE_CODE_MAX_RETRIES`**

`CLAUDE_CODE_MAX_RETRIES` sets the maximum number of API retries for a session run through the TypeScript Agent SDK. Its default is `10` and it is capped at `15`; the cap is lifted only when `CLAUDE_CODE_RETRY_WATCHDOG` is set on Claude Code v2.1.199 or later. Every retry receives a fresh `API_TIMEOUT_MS` window, the time one attempt may wait for response headers.

```typescript
import { query } from "@anthropic-ai/claude-agent-sdk";

const result = query({
  prompt: "Analyze this code",
  options: { env: { ...process.env, CLAUDE_CODE_MAX_RETRIES: "2" } },
});
```